# The debugging sequence for Claude Code plugins

A developer edits a Claude Code plugin (a directory of skills, agents, hooks and MCP servers with a `plugin.json` manifest) and the change has no visible effect. Four checks, taken in order, reveal what Claude Code did with the plugin. The first and last run in the shell, and the middle two run inside a session.

The sequence opens with validation. `claude plugin validate <path>` examines the manifest together with the frontmatter of each skill, agent and command file. On success it reports `Validation passed` and exits `0`. With `--strict`, warnings count as failures as well.

Reloading comes second. Running `/reload-plugins` in the open session applies the edits saved on disk and prints a single `Reloaded:` line containing counts. To verify that a skill arrived, type its `/plugin-name:skill` command or look for the plugin on the **Installed** tab of `/plugin`.

The third check uses `/plugin` in that same session. **Installed** shows the plugin, and its details name the components Claude Code discovered. **Errors** shows whatever failed to load along with the reason, for instance a manifest path that doesn't exist.

Last, `claude plugin list` gives the shell's view. Session-only plugins and skills-directory plugins (those kept in `~/.claude/skills/`) appear in sections of their own, each with `Status: ✔ loaded` or its load error. A plugin under development is included when `--plugin-dir` and its path come before the subcommand:

```bash
claude plugin validate ./my-first-plugin --strict
claude --plugin-dir ./my-first-plugin plugin list
```